`shortcuts_list` and `shortcuts_execute` were two of Claude Code's built-in Claude in Chrome tools. They listed and started shortcuts saved in the extension. Claude Code 2.1.319 removed both from its built-in Claude in Chrome tools, so they are no longer part of that set from this version on.

```
shortcuts_list
shortcuts_execute
```